Subagents in Claude Code, the helpers Claude delegates tasks to, cost mostly tokens. Every subagent sends its own requests, and those count against the same usage as the main conversation. Time can be a cost too: a fresh subagent first has to gather context the conversation already had, so it can end up slower than doing the task in place. By default a subagent is the same model, or a smaller one, which means you gain parallelism or a fresh pair of eyes but not a smarter answer.